**After `stop_reason: "tool_use"`: five steps for Claude API client tools**

A `stop_reason` of `tool_use` on a client tool response starts a fixed procedure:

1. Run the tool that each `tool_use` block names, passing it the block's `input`.
2. Build a new request that retains the earlier messages and appends the response's `content`, unmodified, as an `assistant` message.
3. Append a `user` message holding the `tool_result` blocks.
4. Send it with the `tools` from the first request.
5. Go through the procedure again if the new response also stops with `tool_use`.